Marta inherited a half-finished overhaul of her insurer's old claims system when a colleague moved to another team, and she never saw his conversations with Claude Code. She does not need them. The work was done with the Code Modernization plugin (`code-modernization` in Anthropic's `claude-plugins-official` marketplace), which keeps its state in files, not in chat. Its later commands read the brief, the intent (`INTENT.md`, the record of what the user wants done) and `PREFLIGHT.md` rather than the conversation. A second person or a fresh session can therefore pick the work up.

With the project's files in her folder, Marta runs the `status` command, using the short label her colleague gave the system in place of `<name>`:

```
/code-modernization:modernize-status <name>
```

It tells her where the work stands and what comes next, and she continues from there.